`ramp_limit_exceeded` is an HTTP 429 error code of the Claude Messages API (`POST /v1/messages`), found in `error.details.error_code`. A ramp limit caps how fast usage can grow, and this code means that the request would exceed one. The response carries a `retry-after` header, and the request should be retried once the time given there has passed.